Choosing how to implement part of an agent involves trading cost against power, according to Anthropic's Code with Claude 2026 Workshop W5. A subagent, being a separate agent with its own goal and context window, offers the most power at the most cost. Instructions read on demand, called a skill, sit below it. A tool call is cheapest and weakest, since it is a single deterministic function without state. This ordering is the StockPilot workshop's decision framework.